**Glossary of trust terms for an EFS bucket's IAM roles**

Enterprise Frontier Safeguards (EFS) on Claude Platform can use an Amazon S3 bucket in your AWS account. Its Terraform setup creates seven IAM roles for Anthropic, and these terms explain who uses them.

**Trusted account.** Calls come from Anthropic's AWS account `804820989669`. It exists only in the standard AWS regions.

**Caller pattern.** This is the form of Anthropic role name that a bucket role expects. The transcripts role expects `anthropic-storage-broker-*`, and the review role expects `anthropic-review-broker-*`.

**External ID.** This value ties the roles to an organization or to one customer. It is `anthropic-efs:<organization_id>` when `user_profile_id` is empty and `anthropic-efs:<organization_id>:<user_profile_id>` otherwise. A bucket for one customer of a company that offers Claude must always be applied with the profile ID. An empty value admits calls for the whole organization, which can include that company's other customers.

**Role digest.** These 20 characters make the role names belong to one bucket. Never change the line that computes them:

```hcl
role_digest = substr(sha256("${local.external_id}/${var.bucket_name}"), 0, 20)
```

If either ID changes, the apply stops and says why. Forcing the change replaces the roles, and once "Test setup" has passed, Anthropic can no longer reach the bucket.

**Source identity.** This label names the job of a session. The retained-data roles use these:

- ingest: `anthropic-efs-ingest`
- read: `anthropic-efs-read`
- media-erasure: `anthropic-efs-purge`
- verify: `anthropic-efs-verify`
- maintenance: `anthropic-efs-maint-manifest`, `anthropic-efs-maint-rewrite`, `anthropic-efs-maint-reclaim` and `anthropic-efs-maint-backstop`

**CloudTrail data events.** Turn these on for the bucket to log each delete that a role makes, with the role and its source identity. Lifecycle expiry does not appear in them.